**Newbie question: for async tools on the Claude Messages API, do I mark my slow tool as async in its schema, or is there something else to put in `tools`?**

Your tool's definition doesn't change. What you add is the wait tool, which Claude calls when it has nothing to do until a result arrives. List it beside your custom tools (Python SDK):

```python
tools = [
    {
        "name": "run_tests",
        "description": "Run the test suite of one package. A run takes minutes.",
        "input_schema": {"type": "object", "properties": {"package": {"type": "string"}}, "required": ["package"]},
    },
    {"type": "wait_20261101", "name": "wait", "max_wait_seconds": 600},
]
```

Be careful with `max_wait_seconds`. The API passes that number on to Claude and does nothing more with it: it measures no timeout. Your code answers the `wait` call, so your code has to cap each wait at 600 seconds. Async tools need no beta header of their own.